**Three serializers, one outcome**

During code review, Henrik notices that his team's three services send the web-browsing tool differently when nobody has customized it. One drops the settings field, one writes null, and one writes an empty object. He opens a ticket to find out which is right.

All three are. On the `browser_toolset_20260801` entry (the browser toolset) in the beta Claude Messages API (`POST /v1/messages`), `configs` holds sparse per-member overrides keyed by member name, where a member is one action of the browser tool family. These JSON entries are equivalent:

```json
{"type": "browser_toolset_20260801"}
```

```json
{"type": "browser_toolset_20260801", "configs": null}
```

```json
{"type": "browser_toolset_20260801", "configs": {}}
```

Sparse means that a team lists only the members it wants to change. Wherever a member's key is absent, that member's defaults apply, so overriding `hover` doesn't require spelling out `find`.